Suppose Claude should take on a certain role or perspective for one project, follow the guidelines of a particular workflow, meet requirements tied to a defined set of tasks, or know background that belongs to that project. Each of these needs is bounded by the project and does not extend to the whole account. The Claude feature intended for them is project instructions.